**Q: Our GCP org restricts sharing to our own domain. Could that be why Claude can't use the Cloud KMS key I made? First time doing this.**

It could. Domain restricted sharing is an organization policy, and it blocks the grant to Anthropic's service account. Add an exception to get past it.

That is one of three causes of failed verification for customer-managed encryption keys (CMEK) on Google Cloud KMS, so look at the other two as well:

- **Organization label.** The key needs this label, and its value is your Anthropic organization ID in lowercase.
- **Key version.** A disabled or destroyed version fails the check. The key's primary version must be enabled.

After the fix, repeat the check with **Verify** in the Claude Console, **Add** on claude.ai, or the Admin API's validate call.